**Q: Simplest possible helper script for Claude Desktop on 3P with Claude Models on Google Cloud (Anthropic managed)? Mac and Linux.**

If the user has already signed in with the gcloud CLI (`gcloud auth application-default login`), two lines are enough on macOS or Linux:

```bash
#!/bin/bash
exec gcloud auth application-default print-access-token
```

A helper script is the executable that prints a Google access token for the app; set **Credential kind** to **Helper script** and give its absolute path.

One warning applies. The token this script prints holds every Google Cloud permission the user has. Because of that, don't use this script if your users run Code sessions over SSH.